`BetaTelemetryDestinationStateDisabledParams` is the `state` value that stops deliveries to a Claude API telemetry destination, an OTLP/HTTP endpoint that receives OpenTelemetry spans. Send it to the beta Update a Telemetry Destination endpoint:

```json
{"state": {"type": "disabled"}}
```

Spans produced while the destination is disabled aren't delivered later. A destination that is already disabled keeps its `reason`.